Anthropic's example Python async tool loop for the Claude Messages API, which answers slow tool calls as `running` and sends their results later, has a rule for responses that neither call a tool nor end the turn. When a response stops for another reason, such as `max_tokens`, the loop does two things: it ends, and it leaves that response out of `messages`.